Amara runs a small travel agency and has scripted an assistant that looks up bookings with Claude. Her script stops after a fixed three rounds, because she has no better way to tell when Claude has finished.

The Claude API reports this in each response's `stop_reason`. In a traditional tool calling loop, where the application runs requested tools and calls the model again, the value `end_turn` ends the loop. The final answer can then be read from the first text block. With the Anthropic Python SDK:

```python
if response.stop_reason == "end_turn":
    final_response = next(
        (
            block.text
            for block in response.content
            if isinstance(block, (BetaTextBlock, TextBlock))
        ),
        None,
    )
    return final_response
```

If the response has no text block, `final_response` is `None`. Amara imports `TextBlock` from `anthropic.types` and `BetaTextBlock` from `anthropic.types.beta`, and replaces her round counter with `while True`.